**Troubleshooting the `db-reader` hook in Claude Code**

`db-reader` is an example Claude Code subagent that runs database queries with Bash. A `PreToolUse` hook runs `./scripts/validate-readonly-query.sh` to screen its Bash commands.

**The subagent reports `Blocked: Write operations not allowed. Use SELECT queries only.`**
Claude Code blocked the command because it contained one of the SQL write keywords in the script: INSERT, UPDATE, DELETE, DROP, CREATE, ALTER, TRUNCATE, REPLACE or MERGE. The match ignores case and looks for the whole word anywhere in the command, so read the full command text for one of them.

**The message is `Blocked: can't read hook input`.**
This line failed because `jq` could not read the input, and the script exited with code 2:

```bash
COMMAND=$(echo "$INPUT" | jq -er '.tool_input.command // ""') || { echo "Blocked: can't read hook input" >&2; exit 2; }
```

A missing command does not cause this message. In that case `COMMAND` is an empty string, and the script exits 0, leaving the call unblocked:

```bash
if [ -z "$COMMAND" ]; then
  exit 0
fi
```

**A write reached the database.**
The script stops only commands that contain its keywords. Other writes pass, which is why the connection should use a read-only database user.

**Setup checks**
- Compare the script's location with the `command` field in the hook configuration. The file may live anywhere in the project, but the two paths must match.
- If you are on macOS or Linux, confirm that the file is executable. Run `chmod +x ./scripts/validate-readonly-query.sh` if it is not.